Airtable, Asana, monday.com and Smartsheet are among the tools where a user can continue work that began as a spreadsheet built by Claude. Anthropic listed them on November 10, 2026, next to the options of exporting to .xlsx or CSV and using Claude for Excel. The starting point for that work is Claude Sheets, announced in beta that day.